**Claude in Chrome side panel and history**

The Claude in Chrome side panel saves browser conversations to the user's history. Anthropic described this when it announced that the side panel had become a Claude Cowork session, writing: "What you do there lands in your history." The saving covers both the conversations held in the browser and the work done in the panel.